**Worked example: reading the Saturday dip in the AI Fluency Index**

Suppose a reader of Anthropic's AI Fluency Index (February 2026) notices that the iteration and refinement indicator was lower on Saturday and wonders whether the whole study depends on which day was sampled.

Start with the numbers. The study covered Claude.ai conversations from January 20 to January 26, 2026. Iteration and refinement appeared in 81.4% of Saturday conversations, against a weekday peak of 87.9%. The gap is 87.9 − 81.4 = 6.5 percentage points.

Next, compare that gap with the general pattern. Most behaviors varied by only 1–5 percentage points from day to day, so this one sits a little above the usual range. Anthropic read the slightly lower Saturday rates for some behaviors as a sign of modest differences between casual and purposeful use. It also found that no day showed a meaningful structural deviation.

Then look at another axis of variation. Across English, French, Spanish, Chinese, Japanese, and German, most behaviors differed by 3 percentage points or fewer between language groups.

Putting the day and language results together, Anthropic concluded that the patterns likely reflect consistent habits in how people engage with AI, and are not artifacts of timing, day of week, or linguistic and cultural context.